**Q: Where do I set how much Claude in Chrome is allowed to do on its own?**

Use the drop-down menu on the chat input, which appears in the extension side panel and in Claude Desktop. It offers three permission modes that control what Claude can access and do:

- **Manually approve (Manual):** Claude pauses and asks for your approval before each action.
- **Automatically approve (Auto):** Claude keeps working, reviews each action for safety, blocks whatever it determines to be unsafe, and pauses to ask you when needed.
- **Skip all approvals (Skip):** Claude doesn't pause to ask and nothing checks its actions automatically, except that it is built to ask before each use of a connector tool you've set to "Always ask."

Choose Skip only when you completely trust every action, connector, file, and app involved in the task.